**One model per file in xlsx-author**

xlsx-author, a skill in the earnings-reviewer plugin of Anthropic's financial-services repository, closes its list of workbook conventions with the rule "One model per file." The instruction to Claude reads: "Do not append to an existing workbook unless explicitly asked." An explicit request is the only exception that the skill names, so by default each model written in a headless run gets its own `.xlsx` file.